**At capacity, not over your limit**

The API can be temporarily full for all users at once, a condition separate from any one person's usage limit. Requests rejected for this reason carry status 529 and take nothing from your quota. Claude Code does not surface the final error on the first rejection; it retries several times on its own. After those attempts have failed too, it reports the condition as `API Error: Repeated 529 Overloaded errors`.